**A cap needs prices to count against**

A budget can track only consumption that the platform can price. Claude Managed Agents (beta) therefore returns status 400, saying no list price is available for the model, when a budgeted session would be created with a model lacking a public list price. Look for that model in three places: the advisor set in the multiagent configuration, the session's agent, and the agents under `subagents` or `workflows` listed in `predefined_agents` (Java and PHP: `predefinedAgents`; C# and Go: `PredefinedAgents`).